On iOS, creating Zoom breakout rooms and managing them are jobs for two different helper objects. Creation belongs to `MobileRTCBOCreator`, returned by `getCreatorHelper`, while management belongs to `MobileRTCBOAdmin`, returned by `getAdminHelper`. Both come from the meeting service of the Zoom iOS SDK, as the Zoom plugin for Claude's Breakout Rooms reference demonstrates:

```objc
#import <MobileRTC/MobileRTC.h>

MobileRTCMeetingService *meetingService = [[MobileRTC sharedRTC] getMeetingService];
MobileRTCBOCreator *boCreator = [meetingService getCreatorHelper];
MobileRTCBOAdmin *boAdmin = [meetingService getAdminHelper];
```

The class of that service is `MobileRTCMeetingService`, and the SDK header to import is `<MobileRTC/MobileRTC.h>`.